Every Monday, an event planner named Leila has Claude forward vendor quotes and answer routine confirmations, and she is tired of clicking approve on each one. Auto mode fits that wish. With Claude's Gmail connector in Auto mode, Claude can send, reply to, and forward emails without asking her first.

Two things can still bring back a prompt: an automated check may flag an action as risky, or her organization may require approval. On Team and Enterprise plans, owners decide whether members can let these actions run without asking each time.

Leila should know that the automated check can miss risky actions. For a week of delicate contract emails that she wants to approve herself, she should use Manual instead of Auto.